**Who wins when the end user argues with a rule my backend set? Our support bot has a "no refunds over the plan limit" constraint.**

Your backend does, provided the constraint travels in the `system` role. In the Claude Messages API, a `system` message is treated as coming from you, the application operator, while a `user` message is treated as coming from the end user. In a conflict, system instructions take precedence. Rules placed in `user` turns still get followed, so the role changes priority rather than obedience. On models that accept mid-conversation system messages, such as `claude-opus-5-6`, you can append a `{"role": "system"}` entry to `messages` at the moment the refund constraint starts to matter. Use that role for any operator-level fact or constraint that has to survive a user asking for something different.